Adding the user's next question to a conversation requires the complete previous turn, and the last response of a retry loop may not provide it. When server tools on the Claude Messages API pause and the application resends, the final response covers only the last stretch of the turn, so the earlier paused responses have to be kept too. The same holds for showing the full turn on screen. It is also worth checking that the turn finished: a loop that exhausts its request cap returns a response whose `stop_reason` is still `pause_turn`.